**Q: First project on the Claude API here! I'm giving my agent the bash tool so it can run shell commands, and I've turned on prompt caching. Is there an extra caching setting I need for bash?**

No extra setting exists for it. Bash is a standard client tool with no special prompt caching interaction, so treat it like any ordinary entry in your `tools` array. To cache the tool definitions, add this field to the last tool in the array:

```json
"cache_control": { "type": "ephemeral" }
```

That marker is a cache breakpoint, and it covers the tool definitions from the first one through the marked one. The usual invalidation rule still applies: modifying tool definitions invalidates the tools, system and messages caches together.